**While developing with Claude Managed Agents, is parsing the event stream my only way to see what the agent is up to?**

No, you can watch the session live in the Console. Print this link right after creating the session (TypeScript):

```ts
console.log(`https://platform.claude.com/workspaces/${workspace}/agents/sessions/${session.id}`);
```

`workspace` identifies the workspace that your API key belongs to. It may be `default` only when the key belongs to your organization's Default workspace. In any other case it must be the workspace's ID. The session response doesn't include that ID, so read it from the Console URL bar or keep it as a config value. A `default` link to a session in another workspace lands on a "Session not found" page.